**I call the Claude API directly today and may move to Google Cloud later. Which models can I pick for Managed Agents async tools, and will I have to switch?**

You won't have to switch models. Async tools, the beta Claude Managed Agents feature that lets an agent carry on while its tool calls run, support an identical set of 14 models on the Claude API and on Claude Models on Google Cloud (Anthropic managed):

- **Fable:** Claude Fable 5.2, Fable 5.1, Fable 5
- **Mythos:** Claude Mythos 5.2, Mythos 5.1, Mythos 5
- **Opus:** Claude Opus 5.6, Opus 5.5, Opus 5, Opus 4.8
- **Sonnet:** Claude Sonnet 5.6, Sonnet 5.5, Sonnet 5
- **Haiku:** Claude Haiku 5.5

Claude Platform on AWS has a shorter list.